**Reviewing an edit one change at a time in VS Code**

To review a proposed edit piece by piece, a Claude Code user in VS Code can click accept or reject beneath each individual change in the proposed-change diff tab. Saved memories can be viewed, edited and deleted from inside the Memory dialog, and a message may consist of an attached image with no typed text. All of these are VS Code additions listed under Claude Code 2.1.275.